**I'm sketching a state machine for Claude's message threads. How many states do I need to draw?**

Three operations cover this Messages API beta:

- **Create.** The opening request carries the full conversation, `system` and `tools`, along with `"thread": {"type": "create"}`.
- **Continue.** Each later request carries just the new messages and names the previous response `id` in `previous_message_id`, with `system` and `tools` left out.
- **Replay.** Once the API can no longer continue the thread, which it signals with a 404 and the code `thread_not_found`, you start over with the full conversation, new messages included.

Replay is simply another create request, again with `system` and `tools`. In your diagram, the replay arrow leads back to create, and continuing resumes from the `id` of that new response.